**Keeping Code Review's automatic reviews with a policy file**

A repository that uses Claude Approvals and still wants Code Review to review files automatically needs a rule in `.claude/approvals.yml` whose `paths` match those files and which names `claude/code_review`. The name can go in the `advisory` list or in an `if` condition. A `verdict` must accompany any classifier-naming rule that carries an `if` or runs in observe mode, the mode that only shows what the rules would decide:

```yaml
  - purpose: "Review all changes."
    paths: ["**"]
    mode: observe
    advisory: [claude/code_review]
    verdict: { claude: comments, seats: 2 }
```